**Q: As I understand it, turning on Trusted Devices forces everyone to re-verify every 18 hours before using Claude Code Remote Control, with no exceptions. Correct?**

There is an exception. Trusted Devices normally requires a sign-in no more than 18 hours old, refreshed by signing in again or confirming presence with Face ID, Touch ID, Windows Hello, or a passkey. However, some browsers, such as Chrome, can bind a sign-in to a key stored on the computer through Device Bound Session Credentials (DBSC). When claude.ai accepts that key for Trusted Devices, the member can keep working in Remote Control past 18 hours without confirming presence, while the browser keeps proving it holds the key. Be aware of the limit: the key doesn't show who is using the computer.